**All credentials, all pull requests: what enabling a bundle grants**

Every credential inside a Claude Tag bundle, on every pull request that PR Steward handles across the organization: that is the scope of enabling a bundle for PR Steward. Check the bundle's contents with this in mind before you proceed. The control is at claude.ai/admin-settings/claude-tag (**Organization settings > Claude Tag**). Open the bundle from the **Bundles** tab, find **Where it applies**, flip on the switch in the row labeled **PR Steward**, and finish with **Save changes**.